English text analysis, BM25 ranking and a disabled query cache are the three choices made for the keyword index in the Claude Cookbook's September 13, 2024 contextual retrieval guide. BM25 improves on TF-IDF by accounting for document length and term saturation, and the Python code selects it with `"similarity": {"default": {"type": "BM25"}}`. The analyzer comes from `"analysis": {"analyzer": {"default": {"type": "english"}}}`, and the cache is turned off with `"index.queries.cache.enabled": False`. All three sit under `index_settings["settings"]` in the `create_index` method of the `ElasticsearchBM25` class.